One name or one per route: that's the choice when you issue the proxy's server certificate for a Claude Enterprise MCP tunnel from your own certificate authority. Listing routes means including each route's hostname, such as `docs.abc123.tunnel.anthropic.com`. The single-name alternative is the wildcard `*.<your-tunnel-domain>`. Copy the domain from the tunnel's page in either case. The choice comes up in the "Your own server certificate" option.